**Q: Why does the commercial-legal setup interview ask where our signed contracts are stored before it asks for any agreements?**

Two agents depend on that location. Part 4 of the cold-start interview in Anthropic's claude-for-legal commercial-legal plugin collects seed documents, the templates and signed agreements used to learn your positions. Before requesting them, the skill has Claude ask one infrastructure question: where fully executed contracts actually live, whether in a CLM system, a shared Drive folder, a SharePoint library or something else.

The answer feeds the deal-debrief and renewal-watcher agents. Their weekly sweeps crawl that location to find recently signed agreements and upcoming cancel-by dates.